**Preventing other connectors from framing your embedded site**

A developer who embeds a product editor in an MCP App in Claude can keep other connectors' apps from framing it by being exact in the site's header. Views are served from sandbox hosts, which are subdomains of `claudemcpcontent.com`, so a rule that covers the whole domain also admits MCP Apps belonging to other connectors. The site should name the single sandbox host of its own connector, plus the required `https://claude.ai`, in `frame-ancestors`, and avoid a wildcard like `https://*.claudemcpcontent.com`.